**Shrinking the context without losing what matters**

Two goals compete in an agent that works for a long stretch: the active context should stay small, and certain information has to remain available after older turns are summarized. The first goal can be met on the server, with no bookkeeping in your client, by enabling compaction. The second is met by having Claude record essential information in persistent files that it reads back on demand, which is the job of the memory tool. For long-running agents on Claude Platform, consider using the two in combination.